# Design note: choosing a minimum version for a Claude Code self-hosted runner fleet

Runners are the processes that execute Claude Code cloud sessions in a self-hosted environment, a public beta for Team and Enterprise plans. Several failure behaviors changed between releases, and they inform which version a fleet should pin. `claude --version` reports what a runner has.

**v2.1.228, deleted branches.** A deleted branch fails the session when it belongs to the source the session pushes results to. A read-only git source is dropped and work continues on the rest. If dropping it would leave zero repositories, the session fails; earlier versions started it in an empty directory.

**v2.1.229, supplied hooks.** The reminder that prompts Claude Tag to post its Slack reply is a control-plane-supplied hook. Older runners ignore such hooks. The image also needs a working `python3`, which the hooks run.

**v2.1.246, malformed polls.** Previously a work-poll response that wasn't the expected JSON counted as an empty queue, which could end live sessions or make the runner exit. The runner now rejects it, keeps its live sessions going, retries on the failed-poll schedule, and records it under the `transport` kind of `claude_code_self_hosted_runner_poll_errors_total`.

**v2.1.274, access refusals.** Before this release, a refused access check on a read-only repository failed the start. A runner without a `checkout` hook can now skip that repository and check again at each start, cloning it once its git identity has read access.

**v2.1.301, branch errors.** Older runners also reported other failures as a deleted branch if their output contained `couldn't find remote ref`. When the branch exists, upgrading lets a different failure show its own error.

Pinning v2.1.301 or later covers all five changes.